**If I point a Claude Code dynamic workflow at a whole repo to look for bugs or security holes, what stops the report from being full of noise?**

Verification is built into the pattern. Claude searches the service or repo in parallel, then runs an independent check on every finding so that the report surfaces real issues. Anthropic says early access users and its own internal teams have used dynamic workflows, Claude Code's multi-subagent orchestration feature, this way for codebase-wide bug hunts, profiler-guided optimization audits, and security audits. It adds that the same shape suits hardening passes across an entire codebase, covering auth checks, input validation, and unsafe patterns.